**Q: If I set `max_turns=2` on a "fix the failing tests" job in the Agent SDK, will the code still get fixed?**

Not if the session follows this path. In the Claude Agent SDK, `max_turns` (also written `maxTurns`) caps the turns, each of which is one pass through the agent loop. Take the prompt "Fix the failing tests in auth.ts", where turn 1 runs `npm test` with `Bash`, turn 2 uses `Read` on `auth.ts` and `auth.test.ts`, and turn 3 calls `Edit`. With `max_turns=2`, the loop stops before the edit step, so the file stays unchanged. The full session takes four turns: three with tool calls and one final text-only response.